After shipping a web app, a front-end developer has three chores in Sentry: see which files changed, record that the version went live, and upload source maps. All three sit beneath the release path `/api/0/organizations/{org}/releases/{version}/`, per the Sentry API reference in the sentry-api skill of Anthropic's claude-tag-plugins repository.

A GET on `commitfiles/` lists the changed files. The `deploys/` sub-path takes GET to list deploys or POST to record one:

```
POST /api/0/organizations/{org}/releases/{version}/deploys/
{"environment","name","url","dateStarted","dateFinished"}
```

Source maps and debug files live under `files/`, which also accepts GET and POST. The POST to `files/` is sent as `multipart/form-data`, so he can't reuse the JSON body style from the deploy call for the upload.